Once the Anthropic API key is in the `.env` file, the Claude Academy MCP chatbot still needs its dependencies installed before it can run. This Python project, distributed as `cli_project.zip` in the course "Claude with Google Cloud's Vertex AI", allows either of two installers for that step. A developer can use pip, but the option the course recommends is UV.